**Routing colleagues' questions to the right lawyer**

On time, at risk, late, or waiting on the requester: these are the four statuses that a non-routine question to Legal carries once it reaches the lawyer who covers it. Routine questions, asked by colleagues in plain language, are answered at once. The system relies on two inputs from the legal team, its approved guidance and a record of who handles what. Claude provides it through the "one front door" legal artifact, an editable template in Anthropic's Claude for legal teams.